`calculator(expression: str) -> str` is the Python function behind the example tool in the Claude Cookbook "Tool evaluation" notebook (September 10, 2025). It computes its answer by passing the input string to `eval` with `__builtins__` set to an empty dictionary, which restricts the built-in functions available to the expression. This use of `eval` is for demonstration only. Production code should use a safer alternative, such as a math expression parser.

```python
# Note: eval with restricted builtins is used here for demonstration.
# In production, use a safer alternative like a math expression parser.
result = eval(expression, {"__builtins__": {}}, {})  # noqa: S307
```